An inherited toolkit for a stock-photo captioning service includes scripts that submit bulk jobs, list models, pull spending reports, and name a backup model inside each request. The new owner wants to know which parts survive on Claude Models on Google Cloud (Google managed).

Five API endpoints aren't supported there: the Message Batches API, Models API, Admin API, Compliance API, and Usage and Cost API. Scripts that depend on them need to be retired or rethought. The captioning calls can continue through the Messages API, which is supported.

The backup-model setting is server-side fallback, expressed with the `fallbacks` parameter, and this offering doesn't support it. It has a named replacement: use the client-side fallback pattern instead.